Status 400 covers three Claude API sandbox-restriction cases for code in a `limited` cloud sandbox of Claude Managed Agents (beta):

- Messages API requests redeeming a fallback credit: the message includes `cannot be redeemed from a sandbox with restricted network access; retry without it`.
- Validating an `mcp_oauth` vault credential: it starts with `Requests sent from a sandbox with restricted network access are not allowed to validate a credential.`
- Other calls restricted with 400: it starts with `Requests sent from a sandbox with restricted network access are not allowed to use this endpoint.`